# Three Principles for Choosing AI Projects in a Private Equity Portfolio

Anthropic's financial-services repository on GitHub contains a private-equity plugin, and one of its skills is `ai-readiness`, titled Portfolio AI Readiness. The skill instructs Claude to scan a firm's portfolio companies for AI opportunities and rank where operating-partner time should go. Three of its principles govern which projects deserve that time.

The first concerns the ranking criterion, which the skill states as "Rank by dollars, not excitement." Its illustration sets two projects side by side. One is a boring automation of accounts payable (AP) that saves $400k at a company with $40m in revenue. The other is a flashy chatbot that faces customers. In the skill's view, the AP automation wins every time.

A second principle identifies what usually holds a company back. According to the skill, the binding constraint is almost always data, not models. The test case it offers is the customer list: when a company cannot produce a clean one, AI is not that company's first project, and a data cleanup is. Claude is told to say so plainly.

How the tool is obtained is the subject of the third principle, "Off-the-shelf first." The skill holds that custom builds are slow, expensive and fragile for companies without engineering depth. For that reason it directs Claude to favor tools that a portfolio company can buy and deploy.

Each of these principles matches a part of the skill's workflow. Dollar impact is the first ranking criterion, data availability is the first gate question asked of each company, and every opportunity is recorded as either buy-off-the-shelf or needing a light build.